**A tool server that stopped connecting after an update**

On Monday, Kwame's Claude Code setup reached his team's inventory server without trouble. After he updated Claude Code, that server, which speaks the Model Context Protocol (MCP), would no longer connect.

Version 2.1.287 (October 1, 2026) is the update to check for. It added URL prompts from MCP servers on the 2025-11-25 protocol: a server can ask the user to open a URL, for example to sign in. For a server that no longer connects after this update, the fix is to add one line to that server's MCP config entry:

```json
"bareElicitationCapability": true
```

Kwame runs `claude --version` to see what he has installed, then adds the line to the entry for the inventory server. The setting belongs in the entry of the server that fails.